**Our Rust backend already exports OpenTelemetry traces. Do I have to wrap each Claude API call in a span by hand, or can the client do it?**

The client can do it. Turn on the `opentelemetry-0_33` Cargo feature of the Anthropic Rust SDK, which is currently in beta:

```bash
cargo add anthropic --features opentelemetry-0_33
```

With that feature enabled, the SDK emits one span for each request. Those spans go to the OpenTelemetry tracer provider that your application registers, so registering the provider remains your program's job. For the setup details, look up `telemetry` in the crate's reference on docs.rs (https://docs.rs/anthropic).